Someone who has built artifacts in Claude and wants one link for sharing them can use a Claude profile, found at an address such as claude.ai/u/your-username. The last part of that link is the person's Claude username, the public @name that is unique to them on Claude. Both features are in beta for Ultra plans, and Claude Mobile doesn't offer profiles.